Diners using a restaurant's assistant are told that their table is held, yet the reservation book stays empty. The booking function lives in the restaurant's own backend, and the developer marks a booking as done as soon as the agent's request arrives with a green light.

In Claude Managed Agents that function is a custom tool, which the application runs itself. The agent emits an `agent.custom_tool_use` event, and `evaluated_permission: "allow"` on that event means that the call is the application's to run. It does not mean that the call already ran.

The handler should read `evaluated_permission`, run the booking code if the call is allowed, and send back a `user.custom_tool_result` event. The table counts as held only after the backend's own code succeeds. The field is absent on some `agent.custom_tool_use` events, so the handler can't assume that it is always present.